**Situating context: how Contextual Embeddings enrich a chunk**

Retrieval Augmented Generation (RAG) splits documents into chunks and embeds each one for search. A chunk embedded in isolation often lacks the information that ties it to its document. Contextual Embeddings address this with a *situating context*, a short description written by Claude that says what the chunk contains and where it fits.

The Claude Cookbook guide "Enhancing RAG with Contextual Retrieval" (September 13, 2024) asks for this description with the following prompt, sent after the full document:

```
Here is the chunk we want to situate within the whole document
<chunk>
{chunk_content}
</chunk>
Please give a short succinct context to situate this chunk within the overall document for the purposes of improving search retrieval of the chunk.
Answer only with the succinct context and nothing else.
```

In the guide's sample run on a code chunk, the reply was 76 tokens long. It explained that the chunk held the module documentation and the initial definition of the `DiffExecutor` struct, part of a differential fuzzing executor.

The description is then joined to the chunk before embedding. The context goes first, followed by a blank line and the unmodified chunk, as this Python line shows:

```python
"text_to_embed": f"{contextualized_text}\n\n{chunk['content']}",
```

Doing this for one chunk shows the idea, but a knowledge base has many. The guide's `ContextualVectorDB` class extends its basic `VectorDB` so that contextualization happens automatically during ingestion, across a whole dataset. The work is done once when the database is built, not on every query.